Imagine Claude requests a quick lookup and a long-running report in the same Claude API response. The next user message holds the lookup's result alongside the report's opening `tool_result` block, since first blocks must travel together to preserve parallel tool use. The report is not done yet, and its remaining blocks follow in later messages without breaking the rule. This split between first and later blocks is how async tools, the optional feature for slow custom tools, combine with parallel calls.